The Open Cybersecurity Schema Framework, abbreviated OCSF, is a mapping target for Security posture events on Claude Platform. Those events come from the Compliance API Activity Feed (`GET /v1/compliance/activities`) as activities of type `org_security_control_attestation_updated`, each describing a change to a person's attestation about a security control. An integration that sends them to a security information and event management (SIEM) system can map them to OCSF.